**Explore, Plan, Code, and Commit in Claude Code**

Explore, Plan, Code, and Commit is the recommended workflow for using Claude Code effectively. Its name lists four steps in the order they happen, and two of them, exploring and planning, come before any code is written. The workflow counters a common habit. Without it, most people jump straight to asking Claude to write code, and that shortcut means more course-correcting later on.